**Q: I heard the Zoom plugin's crawl of the iOS Meeting SDK material was mostly docs pages, with only a handful of API reference pages. True?**

No, it is the other way around. The partner-built Zoom plugin for Claude, kept in the anthropics/knowledge-work-plugins repository, has an iOS Reference Map for the Zoom Meeting SDK, and that map records a "Crawl Coverage Snapshot" with two counts. It shows `55` docs pages captured and `643` API reference pages captured, so the API reference pages outnumber the docs pages more than ten to one. Both figures are a snapshot of what the crawl captured. The map lists its sources as https://developers.zoom.us/docs/meeting-sdk/ios/ for the docs and https://marketplacefront.zoom.us/sdk/meeting/ios/annotated.html for the API reference.